Plus AI MCP, the Claude marketplace plugin for creating and editing PowerPoint decks, requires a Plus AI account, and connecting that account is the step for getting started. Two conditions apply to creating and editing presentations: the account needs eligible access, and the work draws on the user's Plus AI credits.